**Client secret or certificate: Claude apps gateway credentials for the IdP**

The client secret of the OAuth registration is what a Claude apps gateway uses to authenticate to the identity provider (IdP). That registration is the confidential OAuth/OpenID Connect web application you create so that Claude Code users can sign in to the gateway. If your IdP uses certificate credentials instead, the gateway authenticates with a certificate that you upload to the same registration.